Suppose you're steering a local Claude Code session from your phone through Remote Control, and one of your claude.ai connectors needs to be authenticated again. The job is split across two places. A terminal on the computer that hosts the session produces the authorization link, and the device you're currently using opens it. The reason for this route is that neither the Claude mobile app nor claude.ai/code offers the `/mcp` panel to a Remote Control session, so the link has to come from a shell command on the host machine:

```bash
claude mcp login "claude.ai Slack" --no-browser
```